**Two kinds of thinking content in a response**

Code that parses Claude API responses can encounter thinking-related content in more than one form. A parser built around a single form would be incomplete, because Claude Platform has two block kinds for this content. One is called the thinking block, and the other is called the redacted thinking block. A response can contain these blocks as part of the thinking feature.